**Delete a Credential on Claude Platform on AWS**

On Claude Platform on AWS, the beta Delete a Credential endpoint is reached at the host `aws-external-anthropic.$AWS_REGION.api.aws`. The request is signed with SigV4 through curl's `--aws-sigv4` option, using an AWS access key ID, secret access key and session token, and it names the workspace in a header:

```bash
curl https://aws-external-anthropic.$AWS_REGION.api.aws/v1/vaults/$VAULT_ID/credentials/$CREDENTIAL_ID \
    -X DELETE \
    -H 'anthropic-version: 2026-10-21' \
    -H 'anthropic-beta: managed-agents-2026-04-01' \
    --aws-sigv4 "aws:amz:$AWS_REGION:aws-external-anthropic" \
    --user "$AWS_ACCESS_KEY_ID:$AWS_SECRET_ACCESS_KEY" \
    -H "x-amz-security-token: $AWS_SESSION_TOKEN" \
    -H "anthropic-workspace-id: $ANTHROPIC_AWS_WORKSPACE_ID"
```